Error handling written for the standard Claude API error shape carries over to the Claude Enterprise Spend Limits API, whose failures follow that format. Should one of them need escalating to support, the identifier to quote is found in the response body as `request_id`. On the sending side, no request to any of the eight endpoints should go out without its version header, `anthropic-version`.